Marcus switches between several branches a day on a mobile app, and he wants his Claude Code skill to start out knowing which branch he is on and which files have changed. A skill is a set of instructions in a `SKILL.md` file, and fixed text cannot carry details that change hourly. The claude-code-setup plugin's skills reference describes dynamic context injection for this case. The syntax is an exclamation mark followed by a shell command in backticks, and it injects live data before the skill runs:

```yaml
## Current State
- Branch: !`git branch --show-current`
- Status: !`git status --short`
```

The first line brings in the current branch through `git branch --show-current`. The second brings in the working-tree status through `git status --short`. Marcus adds these lines to his `SKILL.md`, and the data is gathered before the skill runs.